Visitors at a zoo will ask a touchscreen kiosk about the animals, and the developer of its backend prefers plain HTTP calls over adding a client library. Claude on Amazon Bedrock accepts such calls at the `bedrock-runtime` endpoint. The host carries the AWS region, and the path carries the inference profile ID, which is a routing prefix, a period and the base model ID. For Claude Opus 5.6 in `us-west-2`:

```text
https://bedrock-runtime.us-west-2.amazonaws.com/model/global.anthropic.claude-opus-5-6/invoke
```

The body is JSON, sent with the header `content-type: application/json`:

```json
{
  "anthropic_version": "bedrock-2023-05-31",
  "max_tokens": 1024,
  "messages": [{"role": "user", "content": "What do red pandas eat?"}]
}
```

Since the URL names the model, these three fields are enough. cURL can sign the request with AWS credentials through `--aws-sigv4`. Claude Opus 5.6 is a Covered Model, so its data retention requirement must be met before calling it.